**A named first batch for sector analysis with Claude**

A named first batch is a short, explicit list of tickers that Claude analyzes before you move on to the rest of a sector. For REITs (real estate investment trusts), it replaces the broad prompt "Analyze all REITs" with something more specific:

> Analyze these 5 industrial REITs first: PLD, DRE, FR, TRNO, STAG.

You review the initial results that Claude returns for those five companies and then proceed with additional groups.